**Usage rises while your spend stays flat**

When your app charges a Claude API request to a customer's organization with Linked billing (beta), you should see the request counted as usage without being counted as your cost. **Requests** and **Tokens** include it, while **Your spend** excludes it. Allow time before checking: updates come roughly hourly, and a request sometimes needs a few hours to show. These three figures are on your own User profiles page in the Claude Console.